`list_releases` and `get_release` are the two TestDino tools for looking up releases (milestones), and the `testdino-releases` skill in the TestDino plugin assigns each a separate role. Claude is told to use `list_releases` when the user needs discovery, filtering, or release lookup. It is told to use `get_release` in either of two situations: the user already has a specific `releaseId`, the identifier of one release, or the user needs the full details of a release.